**`GET /health` in the Zoom plugin's webhook server**

The `GET /health` route in the partner-built Zoom plugin's Express.js webhook example reports whether the server is working, to help the endpoint stay up through Zoom's periodic revalidation. It calls `checkDependencies()`. A true result produces HTTP 200 with `status: 'ok'`, a timestamp and `process.uptime()`, while a false result produces HTTP 503 with `status: 'unhealthy'` and a timestamp.

```javascript
app.get('/health', (req, res) => {
  // Check dependencies (database, external APIs, etc.)
  const isHealthy = checkDependencies();

  if (isHealthy) {
    res.status(200).json({
      status: 'ok',
      timestamp: new Date().toISOString(),
      uptime: process.uptime()
    });
  } else {
    res.status(503).json({
      status: 'unhealthy',
      timestamp: new Date().toISOString()
    });
  }
});
```

As written, `checkDependencies()` is a placeholder meant to check the database connection, external APIs and similar dependencies.